Bug reports and feature requests become available to Claude when a support team adds its issue tracker, listed in the setup steps as a project tracker. Internal documentation and KB articles that already exist come from a different connection, the team's wiki, listed as a knowledge base (the term that KB abbreviates). Both are among the four additional data sources, connected via Claude settings, that Anthropic's README suggests for the Customer Support plugin in the knowledge-work-plugins repository.